**The first call when a customer signs up**

Sofia writes the signup flow for a clothing brand's app in Python. When an account is created, she wants to set aside a place where the shopping assistant can keep that person's sizes and budget between visits.

That place is a memory store in Claude Managed Agents, a named container for text files that is scoped to her workspace. The Anthropic Python SDK creates one with `client.beta.memory_stores.create`, which takes a `name` and a `description`:

```python
from anthropic import Anthropic

client = Anthropic()
store = client.beta.memory_stores.create(
    name="Shopper Preferences",
    description=(
        "Personal shopping preferences for a single customer: "
        "sizes, style, budget, favorite brands, and materials to avoid."
    ),
)
print(store.id)  # memstore_01...
```

The returned object has an `id` that starts with `memstore_`. Sofia saves it with the customer's record and later passes it as `memory_store_id` when attaching the store to a session. The feature is in public beta, and its methods require a recent SDK release.